**The sidebar of my Claude Console says "Account managed by AWS." Does that matter for bringing our own encryption key?**

That label tells you which setup for customer-managed encryption keys (CMEK) to follow. Because you see **Account managed by AWS**, use the Claude Platform on AWS procedure: you create an AWS KMS key in your own AWS account, then attach that key to a workspace.

Someone whose Claude Console sidebar lacks the label should take the other route, the procedure called "Set up CMEK with AWS KMS." Both names mention AWS, so go by the sidebar label rather than by the fact that your key will live in AWS KMS.